**Where Terraform's work ends and the application's begins**

Claude Managed Agents divides into things that are declared and things that are run. The Anthropic Terraform provider, which is in beta and may introduce breaking changes, handles the declared side. Its Managed Agents types mostly include `beta` in the name: `anthropic_beta_agent`, `anthropic_beta_environment`, `anthropic_beta_deployment`, `anthropic_beta_vault`, `anthropic_beta_vault_credential`, `anthropic_beta_memory_store` and `anthropic_beta_memory`. Skills are the exception and use `anthropic_skill`.

Sessions are absent from that list because Terraform never creates them. Either the application starts a session, or a deployment starts one on its schedule. The configuration's part is to publish the IDs a session needs as outputs:

```hcl
resource "anthropic_beta_environment" "triage" {
  name   = "triage-env"
  config = { cloud = { networking = { limited = {} } } }
}

resource "anthropic_beta_agent" "triage" {
  name  = "Issue Triage"
  model = { id = "claude-opus-5-6" }
  tools = [{
    agent_toolset_20260401 = {
      default_config = { permission_policy = { auto = {} } }
    }
  }]
}

output "agent_id" { value = anthropic_beta_agent.triage.id }
output "environment_id" { value = anthropic_beta_environment.triage.id }
```

Two lines here affect what happens once sessions run. The `limited = {}` setting restricts the environment's network access; `allowed_hosts`, `allow_package_managers` and `allow_mcp_servers` are added to it only if the job needs them. The permission policy `{ auto = {} }` is the provider's spelling of the API's `{"type": "auto"}`, and with it a call can pause until the client approves or denies it, so the application has to be ready to give that answer. The `tools` entries follow the same convention as the policy: each is keyed by its type, here `agent_toolset_20260401`.